**Q: Does the Claude for Legal contributor agreement only cover what I send in today? And does Anthropic promise anything back?**

It reaches further than today's submission. The Claude for Legal Individual Contributor License Agreement v2.2 applies to both present and future Contributions that you submit to Anthropic, PBC. Anthropic does take on a commitment in return: it shall not use your Contributions in a way that is contrary to the public benefit, or in a way that is inconsistent with its bylaws. The bylaws that count for this promise are the ones in effect at the time of the Contribution.